The 2026 State of AI Agents Report, a guide on claude.com, asked respondents, "What tasks do your employees spend more time on since deploying AI agents?" Learning new skills was chosen by 70% of respondents, strategic or creative work by 66%, and relationship building with clients or colleagues by 60%. In addition, 56% reported that employees spent more time on routine or repetitive tasks.